A provider block written for the Claude API can't be reused unchanged on Claude Platform on AWS or on Claude Models on Google Cloud (Anthropic managed). There the Anthropic Terraform provider, which is in beta, authenticates with the cloud's own credentials, rejects both `organization_id` and `profile`, and offers a smaller set of resources. These differences apply when the block sets `platform = "aws"` or `platform = "google_cloud"`.